**Design note: a separate status for shared channels in a Slack settings dashboard**

*Context.* The dashboard shows one row per Slack channel, filled from the Claude Tag API, a beta API that only Claude Enterprise organizations can use. Reading a channel with `include_inherited` set to `true` combines three levels: the channel, its workspace, and the Slack defaults, which are the organization-wide values set in claude.ai. The organization runs a Slack Enterprise Grid, and several teams share channels across its workspaces.

*Decision.* Rows for channels shared across Grid workspaces carry the status "may differ" instead of pass or fail. The team that owns the dashboard marks which channels are shared.

*Reasons.* Sharing can undercut three columns:

- **Settings.** In a channel shared across Grid workspaces, Claude might use only the Slack defaults, whatever the API returns. A channel-level `model` shown in the row might not be the one in use.
- **On or off.** `enabled: false` in the response doesn't prove that Claude is off. It can be on because it's turned on for the same channel under another workspace.
- **Access.** A Claude Tag Bundle is a named set of access such as connectors and repositories. Sharing a channel with another workspace changes which Bundles apply in it.

*Consequences.* Each shared row displays a reminder to compare the Slack defaults and to check the same channel under the other workspaces. The dashboard header also states its scope. An audit through the Claude Tag API has known gaps beyond shared channels: it leaves out some Bundle attachments, some Bundles, some channels and some Grid workspaces. The dashboard therefore reports what the API returned and doesn't claim to show all of Claude's settings and access in Slack.